**Q: What actually goes into a "plugin" in Claude Enterprise? Is it just a bundle of skills?**

It can hold more than skills. In the Claude Enterprise Plugins API, a plugin is a package that extends Claude for the members of your organization, and it can contain any combination of six component types: skills, commands, agents, hooks, MCP servers and CLIs. A plugin might hold one skill and one MCP server, or one of each type.

Plugins live in containers called marketplaces, and a plugin's name is unique within its marketplace. The Plugins API is available only to Claude Enterprise organizations. It is not available to Claude Platform (Claude Console) organizations or to organizations with HIPAA readiness enabled.